**Logs show thinking blocks that contain only a signature**

When stored Claude API responses hold thinking blocks with a signature and nothing to read, the response isn't corrupt. The signature makes such a block valid, so it should be returned in later requests just as other blocks are. The blank text usually traces to a default: many models use `"omitted"` for `display` in `thinking`. Setting that field to `"summarized"` requests readable text, though Claude Opus 5.6 and Claude Sonnet 5.6 may still leave some blocks empty.